**Q: I created my Claude account with Apple's Hide My Email. Which address do I enter to log in on my laptop?**

Use your @privaterelay.appleid.com address. Enter it on Claude, Claude Desktop, or Claude Mobile and click "Continue with email." A secure login link is sent to that address, and Apple forwards it to the inbox set in your Apple Hide My Email settings. Open the message and click the "Sign in with Claude.ai" link to log in. If the email doesn't appear, check that forwarding is on and that it goes to an inbox you can open. If you have forgotten the relay address and are still logged in to Claude for iOS, it appears under Settings in that app.